**I have two single-cell datasets from different platforms and their gene lists don't line up. How do I see what they share, and what if it's barely anything?**

The sysVI batch-correction reference in the scvi-tools skill (bio-research plugin, anthropics/knowledge-work-plugins) handles different gene sets by intersecting the gene names held in each AnnData object's `var_names`, then printing how many remain.

```python
common_genes = adata1.var_names.intersection(adata2.var_names)
print(f"Common genes: {len(common_genes)}")
```

If too few genes turn out to be common to both systems, the reference suggests two options: use gene mapping, or impute the missing genes. It names both options without giving code for either.